Users of a trip-planning assistant chat for dozens of turns about hotels and sights. Near the end they ask for the hardest thing, a full itinerary that fits the budget and every train time, and the reply comes back fast and shallow.

With adaptive thinking on the Claude API, Claude chooses for each request whether to reason and for how long, and the amount of thinking per request tends to fall as a conversation grows. A late, difficult turn should therefore be steered from the prompt. The developer appends one sentence to that user message:

```text
Please think hard before responding.
```

This steers only that turn, and the cached prompt stays as it is. Reading `usage.output_tokens_details.thinking_tokens` on those final turns shows whether Claude thought more after the change.